Tools need no prompt cache marker of their own when a Go request to the Claude API should cache them along with the system prompt. Marking the end of the system prompt covers both. With several system blocks, the marker belongs on the last one:

```go
System: []anthropic.TextBlockParam{
    {Text: "You are a support assistant."},
    {Text: longSystemPrompt, CacheControl: anthropic.NewCacheControlEphemeralParam()},
},
```

In Claude Go SDK terms, that means setting `CacheControl` on the closing `anthropic.TextBlockParam` of the `System` slice.